**Claude Code says a plugin "would share its folder with" another one, but their names aren't identical. What is it comparing?**

It compares the folders on disk that the two plugin ids map to. Two ids collide when they're the same after `.` and `@` are written as `-`. On macOS and Windows, ids that differ only in capital letters collide as well. Installing both would put one plugin's files in the other's folder, so Claude Code stops with `"<plugin>" was not installed: it would share its folder with "<other>"`, or a variant reading `would share its saved data with`.

The refusal can come from `claude plugin install`, `/plugin`, or an install suggestion in a session. The plugin you already had keeps its files.